**Worked example: tearing down Acme and Northwind in Claude Cowork**

A product manager wants to know how her product stands against two rivals in the second quarter. She follows the Claude Cowork workflow that Claude Academy calls "Competitive teardown and positioning gaps," which is aimed at product teams and shows where you win, where you are exposed and what competitors shipped.

She starts with files. Into a folder on her machine named `Product / competitive / q2` go `our-product-overview.docx` and `positioning-one-pager-q1.pdf`. She already has two competitor screenshots, `acme-pricing-apr.png` and `northwind-onboarding-01.png`. These are optional, but she includes them. Then she selects the folder in Cowork's chat bar and sends this prompt:

```
Build a competitive teardown of Acme and Northwind against us. Browse their product, docs, changelog, pricing page, and recent reviews, and produce a feature and positioning matrix. Call out where we clearly win, where we're exposed, and everything they shipped last quarter that we haven't answered.
```

Two choices in the wording are deliberate. The prompt names Acme and Northwind, because two or three specific products give focused research and a matrix that people can read, whereas "the market" becomes an unfinished survey. It also spells out five places to browse. Together those places cover what each rival ships, what it charges and what its customers report.

Claude reads her files from the working folder and writes its output to the same place. She finds the matrix and the gap brief in `Product / competitive / q2`, next to the files she supplied.